**Connections needed for Claude Tag artifacts**

Claude Tag needs no connection to create artifacts, the documents, pages, charts and files it generates from a Slack discussion. It can work on Slack content alone. One kind of connection adds a capability: issue tracking, with Linear, Jira and Asana as examples. That connection is optional, and its role is to let Claude file tickets from the draft. A channel without it can still get a decision doc or a customer reply drafted from a thread.